**Q: Wix connector for Claude: how many tools, and what are they called?**

Twelve. The Wix listing in the Claude marketplace gives them in this order:

1. WixREADME
2. SearchWixWDSDocumentation
3. SearchWixRESTDocumentation
4. SearchWixSDKDocumentation
5. SearchBuildAppsDocumentation
6. SearchWixHeadlessDocumentation
7. ReadFullDocsArticle
8. ReadFullDocsMethodSchema
9. CallWixSiteAPI
10. ListWixSites
11. ManageWixSite
12. SupportAndFeedback

Going by the names, seven of the twelve concern documentation: the five that begin with "Search" and the two that begin with "ReadFullDocs". Three are site tools, namely CallWixSiteAPI, ListWixSites and ManageWixSite. WixREADME and SupportAndFeedback, the first and last entries, complete the set.